An infrastructure administrator is running Claude's Slack sessions on his company's own hardware. To save resources, he plans one long-lived container with a common disk for every conversation.

That design is unsafe for a Claude Tag self-hosted environment, where sessions run on runners inside your network. Sessions that share a container or a disk can read and change each other's local copies of transcripts and memory. This includes memory from private channels and group DMs, so a session started in a busy general channel could read or alter what another session holds from a private one.

He should set up the runners so that each session gets its own container. Because a shared disk carries the same risk as a shared container, he should also drop the common disk from the plan.